Cursor-based pagination in the Claude Code Analytics API serves organizations with large numbers of users. The first request may include `limit`. If its response has `has_more` set to `true`, the next request passes the `next_page` value as `page`. Requests continue until `has_more` is `false`.

```bash
# First request
curl "https://api.anthropic.com/v1/organizations/usage_report/claude_code?\
starting_at=2025-09-08&\
limit=20" \
  -H "anthropic-version: 2026-10-21" \
  -H "x-api-key: $ANTHROPIC_ADMIN_KEY"

# Subsequent request using cursor from response
curl "https://api.anthropic.com/v1/organizations/usage_report/claude_code?\
starting_at=2025-09-08&\
page=page_MjAyNS0wNS0xNFQwMDowMDowMFo=" \
  -H "anthropic-version: 2026-10-21" \
  -H "x-api-key: $ANTHROPIC_ADMIN_KEY"
```